**Apart from prompts and tools, are there request settings that change how a Claude API agent works through a task?**

Two model parameters are worth knowing:

- **Adaptive thinking** gives Claude control over when to think and how much. Use it when you want Claude to make that call.
- **Effort** adjusts the tradeoff between thoroughness and token efficiency. It sits inside `output_config`.

The relevant part of a request body with both set:

```json
{
  "thinking": {"type": "adaptive"},
  "output_config": {"effort": "medium"}
}
```

`medium` effort is often a favorable balance, and `max` suits work where correctness matters more than cost. Confirm that your chosen model supports each parameter before you rely on it.